**Worked example: adapting a public sample into a Zoom Contact Center App**

Suppose a developer wants a Contact Center App built on the Zoom Apps SDK and starts from a public Zoom sample. The samples validation summary in the contact-center skill of the partner-built Zoom plugin for Claude (repository anthropics/knowledge-work-plugins) gives a way to review the work.

**Checking the structure.** The developer compares the app with the four steps that the summary confirms for this kind of app. The app configures capabilities, queries engagement context and status, and subscribes to engagement change events, so three steps are present. It stores its state in a single shared place, however. The confirmed pattern is to persist state by `engagementId`, the engagement's identifier, so the developer changes the storage to be keyed by that value.

**Checking the manifest.** The sample came with a manifest, and the developer's first plan was to copy it unchanged. The summary warns that some public sample manifests contain values that conflict with the expected Contact Center embedding configuration and that they should be reviewed per environment. The developer therefore goes through the values separately for each environment in which the app will run.

**Settling a disagreement.** One manifest value differs from what the current official docs describe. The plugin's guidance ranks current official docs first, the current platform API reference second, the latest shipped SDK headers/binaries third, and samples fourth. The docs win, and the value is changed. The sample remains useful in the role that the skill assigns to samples, which is architecture guidance and not an immutable source of truth.